**Handling `pause_turn` with the Anthropic Python SDK**

The stop reason `pause_turn` marks a Claude Messages API turn that reached the server-tool iteration limit. This Python example, for a request without the Resumable Messages beta, runs a web search and continues once if the turn pauses. The continuation repeats the first request's tools.

```python
client = anthropic.Anthropic()
response = client.messages.create(
    model="claude-opus-5-6",
    max_tokens=4096,
    tools=[{"type": "web_search_20250305", "name": "web_search"}],
    messages=[{"role": "user", "content": "Search for latest AI news"}],
)

if response.stop_reason == "pause_turn":
    messages = [
        {"role": "user", "content": "Search for latest AI news"},
        {"role": "assistant", "content": response.content},
    ]
    continuation = client.messages.create(
        model="claude-opus-5-6",
        max_tokens=4096,
        messages=messages,
        tools=[{"type": "web_search_20250305", "name": "web_search"}],
    )
```